**How to work through the Claude Academy lesson "AI roles as Delegation outcomes"**

This lesson belongs to the course "AI Fluency for Creative Work". Set aside 30 minutes for it.

1. **Note the three goals.** By the end you should be able to tell five common Delegation decision outcomes apart, decide more intentionally whether AI-generated material appears in the final work your audience encounters, and map your own AI touchpoints to the roles they occupy. A touchpoint is a place where AI shows up in your practice.

2. **Watch the video.** It runs 7 minutes and names the five shapes that a Delegation decision tends to take: No AI, Consultant, Tool Builder, Co-Creator and Medium.

3. **Do the exercise "Where Your Practice Actually Sits".** It has two parts. First, map where AI actually appears in your practice. Then rehearse how a boundary could quietly be crossed.

4. **Answer the reflection questions.** Consider whether anything in your touchpoint map surprised you, and whether you had been avoiding looking on purpose. Next, identify the role that felt most comfortable to claim and the one you would hesitate to say out loud to a client or peer, and ask what is behind the hesitation.

5. **Keep your role map.** The final lesson of the course combines it with your articulation, your lens analyses and your decision memo. Together they become your personal AI use policy, the culminating artifact of the course.